Finding out how many tokens a Claude API request consumed takes only a look at its response. The returned message includes exact figures, for example `{ input_tokens: 25, output_tokens: 13 }`, which gives one count for input and another for output. In the Anthropic TypeScript SDK, after `const message = await client.messages.create(...)`, these figures are read from the `usage` property:

```typescript
console.log(message.usage);
```